Some claude.ai uploads, but not all of them, can be reviewed by a Claude Enterprise organization's AI security server, the HTTPS service that returns allow or deny verdicts. The server sees a covered file's details, and it gets the whole file if an Owner turns on **Send file content**. An upload outside that coverage isn't examined this way. The capability is called file checks, a beta part of Inference hooks.